**Manager said no more spend on this session. What can I still learn?**

*Our Claude Managed Agents dynamic workflow run finished, and I'm not allowed another billed turn. Am I stuck?*

Far from it. A dynamic workflow is the plan the agent writes for a run in Claude Managed Agents (beta), and three traces of it are readable without a paid turn:

1. The run's phases, whose names and descriptions arrive in `workflow_run.created`.
2. The first input of each of the run's threads, in an `agent.thread_message_received` event on that thread's own stream.
3. The `system` prompt of each agent that the workflow defined, on the thread's `agent`.

Together they show how the work was split and what each thread was first told. Only the workflow text itself needs a paid turn, because you must ask the agent for it.